**The same work order shows up twice in our data with different quantities. Will Claude for Manufacturing dedupe it for me behind the scenes?**

Its skills are told not to. The plugin's shared guidance, `absent-is-not-zero.md`, says a duplicate key is never resolved silently. It uses this very case, the same production work order appearing twice with different quantities, and calls it a finding, with both entries to be surfaced. Conflicting counts get similar treatment. Two counts that disagree by an order of magnitude are "a finding, not a rounding error," because one of them is measuring something else. In that case the skill says which count it used and why.